Which permissions apply when Claude works with a person's files on the Voltn file sharing platform? The person's own existing ones, for every action, according to the marketplace listing for the Voltn connector. That listing also explains how sign-in works: it goes through OAuth, and each user authenticates with their own Voltn account.